# Troubleshooting: on-demand sessions that won't leave Queued

**Applies to:** Claude Code self-hosted environments (public beta, Team and Enterprise plans) that use on-demand runners. In this setup, an orchestrator process polls Anthropic for spawn requests and runs your `spawn-runner` hook for each one, and the hook submits a workload that boots a runner.

**Symptom:** Sessions sit in **Queued** or turn **Failed**.

**First checks**

1. Read the orchestrator's `/healthz` body, which reports queue counts.
2. Open the **Cloud environments** admin page (https://claude.ai/admin-settings/cloud-environments) and go to the environment's **Activity** tab.
3. Expand the session. A session that is backing off after a hook failure reads **Queued**, and a blocked one reads **Failed**. Both states expose the spawn error, which is the last 512 characters the hook wrote to stderr. That is why a hook's stderr should carry an actionable message and never a secret.
4. Select **Retry** on a failed session to re-request it.

**When only re-opened sessions are affected**

A session is re-opened when its user sends a message after its runner has exited. One cause of trouble here is a hook that names or deduplicates workloads by session ID:

```bash
name="runner-${CLAUDE_RUNNER_SESSION_ID}"
```

The re-opened session's request repeats the session ID under a new order ID. If the first workload was never removed, the hook creates nothing, no runner starts, and each later request ends identically. The hook may also time out on these sessions.

**Fix**

```bash
name="runner-${CLAUDE_RUNNER_ORDER_ID}"
```

A hook that waits should also exit as soon as it has submitted the workload, since waiting delays the orchestrator's next hooks.

**Recovery:** **Queued** sessions receive their next spawn request without help. **Failed** sessions need an Owner to select **Retry**, or a new message from the session's user.